# How to run merchant-mcp-server on a development machine

merchant-mcp-server, in the anthropics/commerce-agents repository, is the MCP server that a merchant agent hosted on Managed Agents calls over streamable HTTP. Its tools run against a `MerchantBackend`, the connection to a merchant's systems, and without a custom backend they run against the retail example's mock merchant.

**1. Start the server.** It listens at 127.0.0.1:8201/mcp.

```bash
python merchant-agent/managed-agents/merchant-mcp-server/merchant_mcp_server.py
```

**2. Set any configuration through the environment.** The variables are `MERCHANT_MCP_HOST`, `MERCHANT_MCP_PORT`, `MERCHANT_MCP_MERCHANT_ID`, `MERCHANT_MCP_OPERATOR`, `MERCHANT_MCP_SESSION_ID` and `MERCHANT_MCP_MEMORY_FILE`.

**3. Keep the host on loopback.** The server will not accept a non-loopback host unless `MERCHANT_MCP_UNSAFE_ALLOW_NO_AUTH=1` is set. Setting that variable is a statement that your own authenticating gateway stands in front of the server. The check lives in `commerce_common.mcp_server`.

**4. Reach it through a tunnel.** During development, use an HTTPS tunnel that terminates on loopback. The tunnel must rewrite the `Host` header to `127.0.0.1:<port>`. If it does not, the server's DNS-rebinding check answers with HTTP status 421.

**5. Run the tests.** The suite opens an in-memory MCP session to the server and exercises the tools in its tool table: the reads, the staged writes and the other writes.

```bash
pytest merchant-agent/managed-agents/merchant-mcp-server/tests
```